Getting a user's video into the page with the Zoom Video SDK for Web takes two moves: obtain a video element, then place it in a container with `appendChild()`. The examples in the Zoom plugin for Claude handle the placement in app code. The element itself comes from awaiting `stream.attachVideo()`, whose arguments are the user ID and the quality level.

```javascript
const videoElement = await stream.attachVideo(
  currentUser.userId,
  VideoQuality.Video_360P
);
document.getElementById('my-video-container').appendChild(videoElement);
```